**I'm new to Anthropic's legal plugin and haven't run an incident brief yet. Before I try it, could you tell me which parts the report has and what order they come in?**

The incident brief template in the legal plugin's `/brief` skill has nine sections, in this order:

1. Situation Summary
2. Timeline
3. Immediate Legal Considerations
4. Relevant Agreements
5. Internal Response
6. Key Contacts
7. Recommended Immediate Actions
8. Information Gaps
9. Sources Checked

These follow the title and the "Prepared" and "Classification" lines. The skill, which lives in Anthropic's knowledge-work-plugins repository, assists with legal workflows but does not provide legal advice. Qualified legal professionals should review a briefing before anyone relies on it.